Claude needs a cue for when to open a template, reference document, or other supporting file bundled with a custom skill. The cue is the file's path, written into the instructions at the exact step that uses it. An instruction such as "Fill in `assets/report-template.md`" gives Claude both the file and the moment to use it. Authors should limit every such file to a single subject, and the place for these per-step mentions is `SKILL.md`.